**In Claude Cowork's Auto mode, does every connector tool get safety-checked regardless of its permission setting?**

No, the tool's permission setting matters. In Auto mode ("Automatically approve"):

- **"Needs approval"** tools run without asking you, unless an automated check flags the action as risky.
- **"Always ask"** tools prompt you for permission.
- **"Blocked"** tools are denied.
- **"Always allow"** tools run without asking and skip the automated check.

That last case has one exception. If the connector marks a tool as destructive, such as one that deletes data, the tool is still checked, or Claude asks you first. The automated check can miss risky actions, so use Manual if you want to approve each "Needs approval" action yourself.